How does a client page through results from Claude Platform's organization management endpoints? The answer is documented together with two related details: what parameters the endpoints accept and what their responses contain. The page holding all three is the Admin API reference, found at `https://platform.claude.com/docs/en/api/admin.md`.